**Sending chat links to your default browser from Claude Desktop's Code tab**

Holding **Cmd** on macOS or **Ctrl** on Windows while clicking a link in the Code tab chat opens it directly in your default browser. For ordinary clicks, Claude Desktop asks in a dialog: the first external link you click prompts you to pick between the built-in Browser pane and your default browser. That answer isn't permanent. Open the **⋯** menu in the Browser pane, going into **More settings** if the entry isn't listed, and change **Open links in built-in browser**.